# Worked example: what the host writes for issue SHOP-1A

Suppose the Sentry autofix quickstart, which runs one Claude Managed Agents session per Sentry issue, has fixed the issue with short ID SHOP-1A. The agent has pushed its branch and calls the `open_pull_request` custom tool with `branch`, `title` and `body`. The host server answers it through the GitHub API.

**Choosing the target.** The host decides the repository, the base branch and the issue link. The design rules forbid taking any of the three from tool input.

**Writing the link.** The host adds this line:

```
Fixes SHOP-1A.
```

The final period is required. Sentry's reference span runs through plain words and newlines until it meets punctuation, so the period ends the span. Across all the text that the host writes into a pull request, the verbs fix, close and resolve appear exactly once, in that line. A further host sentence such as "This resolves the crash" would break the rule. The function `hasClosingReference` in `src/github.ts` mirrors Sentry's parser, `src/sentry/utils/groupreference.py` in getsentry/sentry, together with GitHub's keyword rule.

**Logging the call.** The log shows the tool name, `open_pull_request`, and leaves out its inputs, because tool inputs are derived from production error data.

**Telling the team.** With the optional Slack extension, the `pr_opened` branch in `handleCustomTool` posts the pull request URL to Slack. The message comes from the host, in wording that the host writes. The quickstart's CLAUDE.md says not to give the session a Slack tool.